Every Friday, Helen types nearly the same long prompt to build a slide deck and a spreadsheet from her team's template. She would like to trigger the whole routine with one short command.

The claude-automation-recommender skill in the claude-code-setup plugin treats this as a case for a skill, meaning packaged expertise, a workflow or a repeatable task. Its decision framework recommends skills for document generation (docx, xlsx, pptx, pdf, which are also in plugins), for frequently repeated prompts or workflows, and for project-specific tasks that take arguments. It also recommends them for applying templates or scripts, since skills can bundle supporting files, and for quick actions invoked with `/skill-name`. One more case is a workflow that should run in isolation, which uses this setting:

```yaml
context: fork
```

Helen's routine matches the document, repetition, template and quick-action cases.